When may Claude still write a list under a strict prose-first prompt? There are two cases: the items are truly discrete and a list is the best format, or the user has explicitly requested a list or ranking. Anything else goes into sentences, as this excerpt instructs:

```text
Instead of listing items with bullets or numbers, incorporate them naturally into
sentences. This guidance applies especially to technical writing. Using prose instead of
excessive formatting will improve user satisfaction. NEVER output a series of overly
short bullet points.
```

These lines belong to the sample `<avoid_excessive_markdown_and_bullet_points>` prompt for current Claude models. On certain models it can strip away structure that the content requires.